**When both the upload and the GitHub check fail at cloud session launch**

Suppose Claude Code is starting a cloud session from your local repository and can't build or upload the repository's bundle. Before attempting that upload, it had checked whether the cloud service could clone the repository from GitHub, and the check hit a timeout, a network error or a temporary server error, so the question stayed open. This combination of failures produces a message that opens with the bundle problem and closes with "The GitHub App preflight failed transiently (network or service hiccup) — retry in a moment to start from GitHub instead".